**When a control's `attestation` is null**

`attestation` is the field on each control in the Claude Compliance API's security posture response that holds the attestation made for that control. It is null when nobody has attested, when attestations of that kind are not enabled for the organization, and while the control's status is `descriptive`, `not_applicable` or `not_evaluated`. It is null as well when the stored attestation is of a kind that the endpoint does not return. A null therefore does not prove that nobody has attested.